# Code review: MCP tool definitions intended for Claude Code

These comments cover a pull request that adds four tools to an MCP (Model Context Protocol) server's `tools/list` response.

**`get_schema`: approved.**

```json
{
  "name": "get_schema",
  "description": "Returns the full database schema",
  "_meta": {
    "anthropic/maxResultSizeChars": 200000
  }
}
```

The `_meta` annotation raises this tool's result size limit in Claude Code to 200,000 characters, and it sits in the right place.

**`find_user`: add server-side validation.** Its input schema has `oneOf` at the root, one branch taking `id` and the other `email`. The Claude API accepts no `anyOf`, `oneOf`, or `allOf` at the top level, so Claude Code merges every branch's properties into one object to keep the tool available. The handler gets whichever arguments Claude chose and must check the combination itself.

**`export_rows`: rename a property.** The top-level property `row count` contains a space. Names at that level must be 1 to 64 characters, limited to ASCII letters, digits, `_`, `.`, and `-`. Claude Code checks this while loading the server's tools and excludes an offending tool, leaving the others unaffected.

The second rule is validity against the JSON Schema draft 2020-12 meta-schema, checked when a schema declares that draft or has no `$schema`. This schema declares another dialect and so skips that check, but the property-name rule still covers it.

**The fourth tool: shorten the name.** Its full name, in the form `mcp__<server>__<tool>`, exceeds 128 characters. The Claude API rejects a request containing such a tool, so Claude Code omits it, which keeps the server's other tools working. Select the tool in `/mcp` to see the full name.